`thinking` blocks can appear at the start of a Claude Sonnet 5.6 response in the Claude API. The thinking also counts toward `max_tokens`, a parameter named `maxTokens` in the Java and PHP SDKs and `MaxTokens` in the C# and Go SDKs. Code written for Claude Sonnet 5.5 with thinking off may not expect either behavior. It can break after the move to adaptive thinking without any API error, so the logic that reads responses needs updating.